**Tasks Anthropic suggested for Dispatch**

Dispatch was a feature for holding one continuous conversation with Claude from phone or desktop; it has since been retired in Claude Cowork. When Anthropic announced computer use, it listed things users could tell Claude to do through Dispatch: check their emails automatically every morning, pull some metrics every week, or spin up a Claude Cowork or Claude Code session for a report or a pull request.